**From dashboard actions toward a full API suite**

Support for the full suite of Cashfree, Payouts, SecureID, PPI and Partners APIs used in real-world integrations is described as a direction of development for one Claude marketplace connector, which says it is evolving beyond dashboard actions toward that goal. Two uses are named for it, operational visibility and developer workflows. These statements come from the marketplace listing for the Cashfree connector.